**`jq` one-liner for a federation assertion's payload**

`jq` can decode the payload of the JWT (the assertion) that a workload sent to Claude Platform's Workload Identity Federation token exchange. With the token in the shell variable `JWT`, run:

```bash
jq -rR 'split(".")[1] | gsub("-";"+") | gsub("_";"/") | @base64d | fromjson' <<< "$JWT"
```

The output lists the token's claims, ready to compare one at a time with the registered issuer and the federation rule's configuration.